**We're evaluating Anthropic's Rust SDK. We'd rather not hand out API keys, and part of our traffic goes through cloud providers. Does the crate cope with either?**

It handles both. The Anthropic Rust SDK, in public beta since December 16, 2026, supports three ways to authenticate: an API key, Workload Identity Federation, or an `ant` CLI profile. An API key is therefore one option among three.

Besides the Claude API, the SDK works with Amazon Bedrock, Claude Platform on AWS, Claude Models on Google Cloud (both the Anthropic managed and the Google managed offerings), and Microsoft Foundry. Install it with `cargo add anthropic`, and expect that minor releases before version 1.0 can break compatibility.